Citations is the Claude API feature to choose for applications that answer questions about documents and must account for where each statement came from. It grounds Claude's responses in documents you supply and returns the exact passages that support each claim. Those passages let a developer track and verify the sources behind a response, and they can also be surfaced to the application's users. All active Claude models support the feature.